Calling `client.organization.rate_limits.list()` in the Anthropic Python SDK yields an organization's rate limit entries from the Rate Limits API, and the `for` loop fetches more pages automatically. The default client takes the Admin API key from `ANTHROPIC_API_KEY`, the same variable that the CLI reads. Each entry offers `group.type`, `models` and `limits`. The check on `entry.models` matters because that field is null for groups that aren't model groups.

```python
import anthropic

client = anthropic.Anthropic()

for entry in client.organization.rate_limits.list():
    models = f" ({', '.join(entry.models)})" if entry.models else ""
    print(f"{entry.group.type}{models}")
    for limit in entry.limits:
        print(f"  {limit.type}: {limit.value}")
```